An interior-design assistant on Claude Sonnet 5.5 ships with a home-made test that compares each logged request to the previous one. The test passes on one flow and fails on another, and the team treats both results as final.

Neither result settles whether preserved thinking holds, meaning whether the Claude API still accepts earlier `thinking` blocks as matching the replayed conversation. A pass can be false because the comparison cannot see media bytes behind a URL, or any part of the request that the log omitted. A failure can be false because the API tolerates some changes that a diff flags.

The API's response is the only ground truth. Replay a test slice with the beta header `thinking-binding-controls-2026-08-01` and this setting, then read `input_transformations` in the response:

```json
"thinking": {"type": "adaptive", "block_binding": {"prefix_mismatch_behavior": "drop_block"}}
```